**After a workflow run finishes, can I still find its threads, or does archiving wipe them from the list?**

They remain listed. The server in Claude Managed Agents (beta) manages a run's threads from start to finish. As the workflow needs an agent, the server creates a session thread for it, and it archives each of those threads no later than the end of the run. Archiving doesn't remove the thread: it stays in the thread list, and its status reads `terminated`.

A finished run therefore shows up as a set of `terminated` threads that carry the run's `workflow_run_id`. Since the server does the archiving, your client has no need to archive a run's threads itself.